# Design note: identifying Claude with a Client ID Metadata Document

**Context.** Our MCP server is a Claude connector with lazy authentication, so users sign in only when Claude calls a protected tool. Our authorization server must know which app is asking before it shows a consent screen.

**Decision.** We use a Client ID Metadata Document (CIMD), specified in draft-ietf-oauth-client-id-metadata-document. Under CIMD, the `client_id` that Claude sends is an HTTPS URL. The authorization server fetches it during `/authorize` and reads Claude's registration details from it.

**What we avoid.** There is no advance registration of Claude, no client database, and no Dynamic Client Registration (DCR) endpoint to operate.

**Precondition.** Claude normally picks CIMD only if our authorization server metadata advertises two values together: `client_id_metadata_document_supported: true`, and `"none"` within `token_endpoint_auth_methods_supported`. With either one missing, Claude looks for a `registration_endpoint` instead.

**Validation in `/authorize`.**

- The fetched document's own `client_id` field has to equal the URL it was fetched from.
- The requested `redirect_uri` has to match an entry in the document's `redirect_uris` exactly. Loopback URIs are the exception: `http://127.0.0.1/…`, `http://[::1]/…` and `http://localhost/…` are compared with the port ignored, because Claude Code binds an ephemeral port at runtime.
- As an optional extra check, non-loopback `redirect_uris` can be required to share the origin of the `client_id` URL.

**Consent screen.** The app asking for access is shown as the host of the `client_id` URL. We do not display the document's `client_name`, since the document is self-asserted.